**`BetaClaudeTagSlackChannel`**

`BetaClaudeTagSlackChannel` is the object that the Claude API returns from Update Slack Channel, the beta endpoint `POST /v1/organizations/claude_tag/slack_channels/{id}`. It represents a Slack channel set up for Claude Tag. The object carries the settings that the channel stores or, with `include_inherited`, the settings that apply in the channel.